To steer Claude Mythos 5.1 or 5.2, Claude Fable 5.1 or 5.2, Claude Sonnet 5.5 or 5.6, or Claude Opus 5.5 or 5.6 toward one particular tool, say which tool in the prompt and set `tool_choice` to `{type: "auto"}`. Adding `strict: true` yields schema-valid arguments, and structured outputs can serve instead of a tool call. What these eight models do not take is a forced choice: the `any` and `tool` types of `tool_choice` both produce HTTP 400 from the Claude API.